**If I upload a document to the channel, Claude Tag stores the whole file in memory, right?**

It doesn't. Claude Tag saves details from a document, not the file itself. To get those details into the Slack channel's memory, attach the file and name what you want remembered. For example, attach a project brief and tell Claude to remember for this channel who owns each deliverable. Claude saves those details as notes, and the file itself is not part of memory.

Pick short, stable facts, because long entries crowd out everything else. If the document is a longer playbook, such as a runbook or style guide, link it in the channel or store it in a repository Claude can read.